**Sessions that never get past preparing the repository**

Gareth, an IT administrator at an engineering firm, has an older runner image with Git Credential Manager installed. Some Claude sessions sit at repository preparation with no progress and no error.

The Claude Code version is the first thing to check. In a Claude Code self-hosted environment (public beta on Team and Enterprise plans), the runner clones repositories for the cloud sessions it executes. Before v2.1.229, repository preparation could hang on a Git Credential Manager prompt.

If Gareth's runner is older than that, he should update it to v2.1.229 or later. The runner's built-in clone and fetch set `GCM_INTERACTIVE=never`, so Git Credential Manager doesn't open a sign-in dialog. He still needs a credential that works without a prompt, or a repository the session pushes results to will fail preparation after a few retries.